Launch is near for a crowdfunding campaign researcher whose agent follows links that strangers post on campaign pages. The founder assumes that Anthropic's library hardens the address rule for her.

With the beta browser toolset in the Python and TypeScript SDKs, the developer writes the URL policy and is responsible for making it ready for production. That includes hostnames and URLs that come from page content, which an attacker can choose. Clicked links, submitted forms, redirects, and a page's own requests are visible only to the driver, so intercept them there with the policy's rules. This Python hook is registered on a Playwright browser context with `context.route("**/*", self._guard)`, and `is_allowed` is the function her policy calls:

```python
def _guard(self, route):
    if not is_allowed(route.request.url):
        return route.abort("blockedbyclient")
    route.continue_()
```

Such a hook misses WebSocket handshakes, service-worker requests, and redirect hops. Block service workers, and check the other two with a hook that sees them.